# Worked example: winding down a Claude Tag project

An Owner of a Claude organization has finished a project that used Claude Tag, the Claude app for Slack, in `#launch-plan`. The channel used a bundle, a set of credentials for Claude, made for this project. The workspace has its own installation of the app and belongs to a Slack Enterprise Grid.

**Revoking access.** The Owner opens the bundle's page and chooses **Delete bundle**. The bundle's credentials are removed everywhere it applied, although running sessions may hold a revoked credential for a short window. The channel's memory, routines, and session transcripts are untouched by this step.

**Clearing the channel.** Other teams in the workspace still use Claude, so uninstalling would be too broad. Removing the channel's scope, its own entry under **Claude's access > Channels**, deletes one channel's data and leaves Claude in the workspace. Because the workspace's switch is on, Claude would keep answering in the channel with inherited access, so the Owner first runs this in Slack:

```
/remove @Claude
```

The **⋯** menu on the channel's page lists **Remove this scope**, and choosing it deletes the sessions, memory, routines, and published artifacts of `#launch-plan`.

**Retiring the workspace.** Months later the whole workspace is to stop using Claude, and the Owner wants its Claude data gone. The Grid is connected to Claude, and an org-wide installation includes this workspace, so an uninstall alone might not delete the data. The Owner asks a Slack Org Admin (an Org Owner would also do) to remove the workspace from the org-wide installation, and only then uninstalls. Had the goal been to keep the data, the workspace's own installation would have stayed in place.